An online shop's merchandiser has orders in Snowflake where each row holds a nested blob with the customer and a list of items. He wants one row per item, showing its name and quantity. The sql-queries skill in Anthropic's Data Analyst plugin shows how Snowflake handles this semi-structured data, stored in the VARIANT type. A colon path walks into the structure and `::` casts the result, as in `data:customer:name::STRING` or `data:items[0]:price::NUMBER`. The skill also lists `PARSE_JSON('{"key": "value"}')` and `GET_PATH(variant_col, 'path.to.key')`. To turn the list into rows, he uses `LATERAL FLATTEN`, gives it the alias `item`, and reads each field from `item.value`:

```sql
SELECT
    t.id,
    item.value:name::STRING as item_name,
    item.value:qty::NUMBER as quantity
FROM my_table t,
LATERAL FLATTEN(input => t.data:items) item
```